July 2025 is where the training data stops for one of the Haiku models, Claude Haiku 4.5. Claude Haiku 5.5 has a later knowledge cutoff, with data up until June 2026. Someone asking about an event from late 2025 is past the cutoff of Claude Haiku 4.5, so that model's reply may be inaccurate or show no awareness of the event.